A support engineer is triaging two bug reports against Anthropic's Rust client library. In one, a real answer from the API contains an enum value that the library's types can't hold. In the other, retries misbehave. He needs to decide where each fix belongs.

The CLAUDE.md of anthropics/anthropic-sdk-rust says generator-owned behavior is fixed in the generator or in the OpenAPI spec that the code is generated from. A real response that the generated types can't represent (a missing field, an unknown enum member, a nullability mismatch) is a spec bug, which covers his first report. Broken generated plumbing (request building, retries, SSE decoding, serialization) is a generator bug, which covers the second.

If a local patch has to land first, the pull request must say that the real fix is upstream.